A key that has no organization of its own must say which organization to read each time it calls List Connector Request Blocks, the beta Claude API endpoint for Claude Enterprise organizations. It does so with the `organization_id` query parameter. The same parameter yields a 404 when a key points it at an organization other than its own. The exception is a `read:org_audit` or `read:compliance_org_data` key made for all of a parent's linked organizations, which can name a child organization.